**Long debugging session, compacted in my own code. Is a status snapshot ("here's where we are") enough for Claude Fable 5.1 to resume?**

A snapshot covers only part of what Anthropic's client-side compaction instruction asks Claude Fable 5.1 to keep. That instruction, used when your code swaps a long history for a summary, preserves how the work got here along with where it stands. On the history side, the summary records problems that came up and how each was handled or resolved, plus options that were raised, tried, or set aside, and why. On the status side, it records what has been covered, settled, or completed so far, and anything still open, unresolved, promised, or expected to happen next. For your session, that means an abandoned fix and the reason for abandoning it belong in the summary.